**A passing request on Claude Fable 5.1 doesn't prove the history was intact**

An application changes an earlier message, resends its thinking blocks to Claude Fable 5.1, and gets a normal response. That outcome says little, because by default this model may or may not reject such a request with the "bound to a different conversation" 400. Claude Opus 5.5 is equally uncertain, as is Claude Mythos 5.1 outside the Claude API, Vertex and Foundry. To have changed history fail every time on them, send beta `thinking-binding-controls-2026-08-01` and give `thinking.block_binding.prefix_mismatch_behavior` the value `"error"`:

```
thinking.block_binding.prefix_mismatch_behavior: "error"
```